# Worked example: estimating token overhead for Claude computer use

A team runs a desktop task that takes 20 requests and wants to know how many input tokens the computer use tool's declaration adds. Computer use follows standard tool use pricing, so the estimate is made in tokens.

**Toolset with default members.** Declaring `computer_toolset_20260801` adds roughly 4,500 input tokens to a request, which pays for the member tool definitions and the tool use system prompt. The figure is about 4,590 on Claude Sonnet 5 and about 4,520 on the other supported models. On Claude Opus 5, 20 requests come to about 20 × 4,520 = 90,400 tokens.

**Toolset without zoom.** Turning off the `zoom` member saves about 410 tokens per request:

```json
{
  "type": "computer_toolset_20260801",
  "configs": {
    "zoom": { "enabled": false }
  }
}
```

That leaves about 4,110 tokens per request on Claude Opus 5, or about 82,200 across the run.

**Earlier beta versions.** For `computer_20251124` and `computer_20250124`, the numbers are different: 466–499 extra system prompt tokens, plus about 735 input tokens for each tool definition (measured with `computer_20250124`). One definition gives roughly 1,200 to 1,235 tokens per request. Those figures don't carry over to the toolset.

**What these totals leave out.** Screenshots and zoom images returned in tool results are billed as image input. Tool execution results sent back to Claude consume tokens as well. Bash and text editor tools used alongside computer use have token costs of their own.

**Getting real numbers.** The token counting endpoint estimates a request before you send it, and the `usage` field of the response reports the exact count afterward.